Faster iteration on user feedback, whether the users are internal or external, led one company both to build better products and to ship them faster. Quick validation of ideas is therefore something it treats as very important, and AI agents are part of that validation loop. This is why Spotify has always optimized the path from idea to production, according to Niklas Gustavsson, who described the approach to Claude Code creator Boris Cherny in the Office Hours series.